A content strategist at a legal publisher wants to see which keywords rival sites rank for and who links to her own articles. Her team already has accounts with Ahrefs and Serpstat. The `seo-tools` skill in the Windsor.ai for Organic Traffic plugin for Claude reads SEO (search engine optimization) tool and webmaster data through Windsor.ai. From Semrush, Ahrefs, SE Ranking and Serpstat it reads rankings, keywords, backlinks and competitors. It also reads search performance from Bing Webmaster Tools and data from PageSpeed Insights. Both of her tools are among the four named, so her questions to Claude about competitors' keywords and her own backlinks belong to this skill. Its description uses the verb "read," meaning it retrieves data from these services.